Claude Code's Monitor tool, which runs a command in the background and passes each line of output to Claude, became supported on three cloud providers: Amazon Bedrock, Google Cloud, and Microsoft Foundry. Anthropic's changelog announced the change and said that it covers plugin monitors as well as the Monitor tool itself. Using either one on those clouds requires Claude Code 2.1.310 or later.